Archived local sessions in the Claude Code VS Code extension behave differently from version 2.1.336 onward. When the user sends a message in one of them, that session returns to the session list. Anthropic's changelog states this change for local sessions and names sending a message as the action that brings a session back.